**Pointing the endpoint at an internal machine**

A developer at a car rental company builds an AI security server on an internal box and enters its private IP address as the endpoint for Inference hooks, the Claude Enterprise feature that asks such a server for allow or deny verdicts. **Recent errors** fills with `DlpWebhookDisallowedAddressError`.

This error means the URL's host is a private or internal IP address, an IPv6 address, or `localhost`. Outside shadow mode it counts toward the circuit breaker, which stops enforcement after sustained failures.

His next idea is a DNS name that resolves to the same machine. That still fails, under a different label: a hostname resolving to such an address appears as `DlpWebhookTransportError`.

The working setup is an `https://` URL on port 443, on a publicly routable host, reachable without redirects. Tunnel services such as ngrok are blocked, so he should use a domain the company controls.